A first-time NIH-funded investigator testing a biologic wants starter wording on how long his team keeps following a participant after a serious medical event.

Section 8.3.6 (Serious Adverse Event Reporting) of the FDA clinical protocol template in Anthropic's clinical-trial-protocol skill offers two alternative example texts to customize as needed. Example 1 applies to drug or biologic protocols, and Example 2 applies to device protocols. He takes Example 1, which says: "All serious adverse events (SAEs) will be followed until satisfactory resolution or until the site investigator deems the event to be chronic or the participant is stable." It adds that other supporting documentation of the event may be requested by the Data Coordinating Center (DCC) or study sponsor and should be provided as soon as possible. The template allows example text to be incorporated as written or tailored, so he adapts Example 1 and deletes the device text.